A graduate student in soil science was beginning a literature review and wanted to know whether Claude could be given tools meant for academic articles in particular, as opposed to ordinary web pages.

The Firecrawl plugin, listed in the Claude marketplace for searching and extracting web data, has a group of tools for this. Its listing says Firecrawl helps users research scientific papers, and four of its 13 tools deal with papers:

- `firecrawl_research_search_papers`
- `firecrawl_research_inspect_paper`
- `firecrawl_research_read_paper`
- `firecrawl_research_related_papers`

All four share the prefix `firecrawl_research_`, which sets them apart from the plugin's other tools, such as `firecrawl_search` and `firecrawl_scrape`. Their names refer to searching for papers, inspecting a paper, reading a paper and related papers. The student can get them by using the "Add to Claude" link on the Firecrawl listing.